**Our internal style rules differ from common industry practice. How do I stop Claude from blending the usual conventions into answers about our rules?**

Tell it so explicitly. The technique is called external knowledge restriction: you instruct Claude to use only the information in the documents you provide and not its general knowledge. For example:

```text
<documents>
{{DOCUMENTS}}
</documents>

Answer using only information from these documents. Do not use your general knowledge.
```

Anthropic counts this among the advanced techniques for reducing hallucinations, which are outputs that are factually incorrect or inconsistent with the given context. It can sit alongside a basic one, permission to say "I don't know", for questions that your documents don't cover. The restriction reduces errors without eliminating them, so validate anything critical.